**Q: My plan was to patch one inner field of a request by putting a partial array in `extraBodyParams`. The rest gets deep-merged, right?**

It doesn't. In the Anthropic PHP SDK, `extraBodyParams` is the `RequestOptions::with()` option that adds fields to the request body, and a key there that matches a documented parameter replaces that parameter entirely. Nested values that you passed through the normal argument go away with it. For example, a `messages` key in `extraBodyParams` takes the place of the whole `messages` array instead of adding to it. Supply the complete value whenever you override a parameter this way.

Query parameters follow a separate rule. Set each one in a single place, either as a documented parameter of the method or in `extraQueryParams`, and don't set it in both.